# Timeline: selected Claude Code changes from 2.1.77 to 2.1.80

**2.1.77: agents and background work.** The Agent tool dropped its `resume` parameter. From this release, the way to pick up an agent spawned earlier is the call `SendMessage({to: agentId})`. `SendMessage` also changed its handling of stopped agents: it began resuming them in the background, whereas before it returned an error. Background bash tasks received a limit of their own, and Claude Code began killing any whose output passed 5GB so that runaway processes could not fill the disk.

**2.1.77: sandbox reads.** A new sandbox filesystem setting, `allowRead`, made it possible to re-allow read access within an area that `denyRead` blocks.

**2.1.78: a custom model entry.** Setting the environment variable `ANTHROPIC_CUSTOM_MODEL_OPTION` began placing a custom entry in the `/model` picker. Variables with the suffixes `_NAME` and `_DESCRIPTION`, that is `ANTHROPIC_CUSTOM_MODEL_OPTION_NAME` and `ANTHROPIC_CUSTOM_MODEL_OPTION_DESCRIPTION`, are for display and are optional.

**2.1.80: channels.** Claude Code introduced `--channels` as a research preview. The flag allows MCP servers to push messages into a session. Version 2.1.81 followed with a permission relay for `--channels`, through which channel servers that declare the permission capability can forward tool approval prompts to a phone.